# How to fill in the address fields when connecting an authorization server to Claude Tag

Claude Tag's **Federated agent access** page, under **Claude Tag** in the admin settings sidebar, is where you connect an authorization server. You need to be an organization Owner or an admin with full Claude Tag management permission. The **Connect an authorization server** dialog validates two address fields, **Token endpoint** and **Issuer URL**.

1. **Enter the token endpoint.** Use the public address the server answers on, such as `https://auth.example.com/oauth2/token`. A path is allowed. A port, query, fragment, or sign-in details are not.
2. **Check the host type.** The console refuses IP addresses, private-network names, Anthropic-owned hosts, and hosts that cloud providers use for token exchange.
3. **Decide on the Issuer URL.** This field sets the token's audience, the value that names the server the token is meant for. Enter the issuer identifier your authorization server uses, or leave the field empty so that the token endpoint itself becomes the audience.
4. **Keep the issuer on the same host.** A filled-in **Issuer URL** must be an HTTPS URL on the token endpoint's host. For the endpoint above, `https://auth.example.com` qualifies. The token is only ever presented to that server, so its audience must name that server. A value that breaks the rule produces "The issuer URL must be an https URL on the same host as the token endpoint. Leave it empty to use the token endpoint as the audience."
5. **Watch the length.** Each of the two fields takes at most 256 characters. If "The address is too long. Issuer URLs have at most 256 characters." appears under **Issuer URL**, check whether you pasted a longer value by mistake, and reduce the field to the issuer identifier alone.